**Lab: a first Go tool runner with a parameter change**

In this lab you build a tool runner with the Go SDK (the feature is in beta), step it to completion and change one request parameter along the way. It assumes a client, a context `ctx` and a tool `getWeather` defined with the SDK helpers.

**Step 1. Create the runner.** `client.Beta.Messages.NewToolRunner` takes two arguments: a `[]anthropic.BetaTool` slice and an `anthropic.BetaToolRunnerParams` struct. The struct carries the request in `BetaMessageNewParams` and the loop bound in `MaxIterations`.

```go
runner := client.Beta.Messages.NewToolRunner(
	[]anthropic.BetaTool{getWeather},
	anthropic.BetaToolRunnerParams{
		BetaMessageNewParams: anthropic.BetaMessageNewParams{
			Model:     anthropic.ModelClaudeOpus5_6,
			MaxTokens: 1024,
			Messages: []anthropic.BetaMessageParam{
				anthropic.NewBetaUserMessage(anthropic.NewBetaTextBlock(
					"Do I need an umbrella in Seattle today?",
				)),
			},
		},
		MaxIterations: 10,
	},
)
```

**Step 2. Drive the loop.** Handle `err` first. A `nil` message from `NextMessage(ctx)` means that the conversation is complete, so break on it.

```go
for {
	message, err := runner.NextMessage(ctx)
	if err != nil {
		log.Fatal(err)
	}
	if message == nil {
		break
	}
	runner.Params.MaxTokens = 2048
}
```

**Step 3. Reason about the last line.** `Params` is a public field, so a plain assignment is enough. Java code would call `runner.params()` to read the same information, PHP code would call `$runner->getParams()`, and Ruby code would modify it with `runner.params.update(...)`. The first request uses a limit of 1024 tokens, and the assignment takes effect on the next API request.

**Check your understanding.** Does the assignment discard the message that was just returned? It does not. The Go runner always appends the assistant message and tool results, whatever you do to `Params`. This sets it apart from the other SDKs.